**The command is the same, the shell may not be**

Between the moment a shell command is proposed and the moment you approve it, the state of the shell can become different. Pending approval doesn't lock it. This matters to Claude Managed Agents (beta) clients that confirm `bash` calls in sessions with async tools, the setting that lets an agent go on with other work while a tool call is open.